At a software distributor, a revenue accountant has been asked to show that sales were approved, delivered, priced and booked in the right period. He needs a list of what to check for each sampled order.

The finance plugin in Anthropic's knowledge-work-plugins repository has a `sox-testing` skill for SOX 404 testing of internal controls over financial reporting. Its Revenue Recognition template, which the skill tells Claude to provide for that control area, has five steps:

1. Verify sales order approval and authorization.
2. Confirm delivery/performance evidence.
3. Test revenue recognition timing against contract terms.
4. Verify pricing accuracy to the contract or price list.
5. Test credit memo approval and validity.

He names the revenue cycle (order-to-cash) area and a period:

```
/sox revenue-recognition 2024-Q4
```

The result is not audit or legal advice, and qualified financial professionals should review it before it enters audit documentation.